You may not know whether the pre-upgrade release of self-hosted Claude Managed Agents will accept a database that the upgrade migrated. Starting that release answers the question, and a refusal alters nothing in the database, so you can restore the backup afterward. When the choice between the two rollback methods is unclear, attempt the redeploy first.